The only account owner at a comic-translation studio is going on leave and drafts a handover list for a deputy, who normally signs in to the Claude Console as **Developer**. The studio uses Claude Platform on AWS, and the owner wants to know which chores need the higher role.

The deputy must sign in with the **Admin** role to:

- open the **Logs** page
- use the **Compliance** page, which turns on the Compliance API
- use the **HIPAA compliance** card, which is for organizations with an active private offer
- register AWS KMS keys
- request higher rate limits
- set monthly spend limits for the organization and its workspaces
- create, rename, or archive workspaces in the Claude Console

The role is selected on the Claude Platform on AWS page of the AWS Console before clicking **Sign in**, so the deputy's IAM policy has to permit selecting Admin.